**Q: If we connect a monitoring tool today, do we only see Claude activity from now on? I'd also like to know about AI tools people use without telling IT.**

Concentric AI Semantic DLP (data loss prevention) addresses both points. Through its integration with the Claude Compliance API, it captures every prompt, response, and attachment, including historical activity across Claude's browser and desktop apps. It also gives organizations visibility into the AI tools employees use, including shadow AI, meaning tools adopted without IT's approval. Teams use it to strengthen governance, accelerate investigations, and demonstrate compliance. The Compliance API is the interface that security platforms use to monitor Claude activity. It provides conversation content for Claude Enterprise, but prompts and model responses are not available through it for Claude Platform.